# Code review: a multi-tenant Python service on the Claude Agent SDK

The pull request adds this handler to a shared container that serves several tenants and can be moved between nodes.

```python
from claude_agent_sdk import query, ClaudeAgentOptions


async def handle(prompt: str, tenant_dir: str):
    async for message in query(
        prompt=prompt,
        options=ClaudeAgentOptions(cwd=tenant_dir),
    ):
        print(message)
```

**Comment 1: transcripts will disappear.** The per-tenant `cwd` is correct, but session transcripts still go to local disk, under `~/.claude/projects/` by default. A restart, a scale-down or a move to another node removes them. Persisting transcripts from one host to the next is the job of a `SessionStore` adapter, so please add one. Since tenants share this service, give each of them a distinct storage location, for example a separate key prefix in the adapter.

**Comment 2: hardening is incomplete.** Securing an Agent SDK deployment means addressing network controls, credential management and isolation hardening. On isolation, the default behavior reads settings and `CLAUDE.md` memory files from the filesystem, and these can carry one tenant's context into another's session. Change the options as follows, where `config_dir` is a path that no other tenant can read:

```python
options=ClaudeAgentOptions(
    cwd=tenant_dir,
    setting_sources=[],
    env={
        "CLAUDE_CONFIG_DIR": config_dir,
        "CLAUDE_CODE_DISABLE_AUTO_MEMORY": "1",
    },
)
```

In Python, `env` is merged on top of the inherited environment, so `PATH` is kept. The network side still needs per-tenant egress rules at the proxy.

**Comment 3: nobody can see the spend.** Tokens typically cost an order of magnitude or more above the container itself, and one long session can consume dollars. The Agent SDK's cost tracking gives token and cost accounting per session, and this handler should use it.